**My usual role gives one-hour sessions. Good enough for the AWS CLI route to Bedrock ZDR?**

It isn't. Requesting access to zero data retention (ZDR) for end customers on Amazon Bedrock needs an AWS session with at least one hour left, so use a role that allows sessions longer than an hour.

While you're arranging that, check the other requirements. The role has to be in the account, able to run the setup commands, and hold both the `sts:GetWebIdentityToken` and `sts:TagGetWebIdentityToken` permissions. Your AWS CLI must be version 2.42.0 or later. AWS's guide to trusted access programs has the details.